**We're scaling our refresh service from one instance to five. What does Anthropic's sample not cover?**

Anthropic's full refresh sample for Claude Platform OAuth Linked billing (beta) leaves three jobs to you:

- **A shared lock.** Its per-customer lock doesn't reach other replicas, so all five need one lock in common.
- **Waiting and resending after a `429` or a `503` refusal.** The sample reports these as an error and doesn't retry them.
- **Pausing other customers' refreshes after a lost refresh,** on every replica.

You also implement the storage functions for your own secret store. In Python they are `load_tokens()` and `save_tokens()`; TypeScript, Go, Java and PHP use `loadTokens()` and `saveTokens()`, and C# uses `LoadTokens()` and `SaveTokens()`.